A restarted prompt cache is what a live Claude API conversation pays when its `system` prompt or `tools` list is trimmed partway through. If the model runs the preserved-thinking check, which compares the conversation as sent, thinking blocks in the history become invalid too. Rolling such changes out only to new conversations avoids both effects, if the harness supports that. One kind of deferral remains valid: declaring tools from the start with `defer_loading`, so their definitions load when needed.